**Where the organization restriction goes on a Mac**

The Mac administrator at a design studio wants Claude Desktop sign-in limited to the studio's accounts. The Macs already carry a machine profile for the app, and he isn't sure whether the restriction belongs there or somewhere new.

It belongs there. On macOS, if the Mac has a machine profile for Claude Desktop, the `forceLoginOrgUUID` key is added to that profile, with the studio's Claude organization ID as its value. An administrator who works from the Claude Desktop configuration template sets the same key through the **Required organization** setting.

Before deploying, he updates the Macs to Claude Desktop 2.37337.0 or later, since earlier versions ignore the Enterprise Admin Console when this key is set. If the existing profile sets only app-behavior keys, adding this one changes which settings apply. He restarts the app once the profile arrives.